**Q: `hook_registered` events from Claude Code have no matcher on them. Bug? And how do I tell where a hook was defined?**

It's expected. The `claude_code.hook_registered` OpenTelemetry event carries `hook_matcher`, the matcher string from the hook's configuration, only if the hook has a matcher and you set this variable:

```bash
export OTEL_LOG_TOOL_DETAILS=1
```

For origin, read `hook_source`. Its values are `"userSettings"`, `"projectSettings"`, `"localSettings"`, `"flagSettings"`, `"policySettings"`, and `"pluginHook"`.

Two more attributes describe the hook itself. `hook_event` names the hook event type, for instance `"PreToolUse"` or `"PostToolUse"`. `hook_type` gives the implementation: `"command"`, `"prompt"`, `"mcp_tool"`, `"http"`, or `"agent"`. Claude Code logs one such event per configured hook when a session starts.